**Usage credits on Pro, Max, and Ultra**

Usage credits let an individual Claude subscriber keep using Claude with their plan after reaching a usage limit, once they are enabled. The limits they cover depend on the plan. On Pro, they apply after the five-hour session limit or the weekly limit. On Max, they apply after the five-hour session limit, the general weekly limit, or the separate weekly limit for Fable. On Ultra, they apply after the general weekly limit or the separate weekly limit for Fable.